# One agent, seen three ways

A Claude API agent managed by `ant apply` (`ant` CLI 1.30.0 or later) appears in three places: a file you write, a plan you approve, and a record you commit. The path `./agents/summarizer.md` links all three.

## As intent: the file

```markdown
---
name: Summarizer
model: claude-opus-5-6
---

You are a helpful assistant that writes concise summaries.
```

Between the `---` lines go configuration fields; besides `name` and `model`, these can include `tools`, `skills` and `multiagent`. Whatever follows is the system prompt. Nothing in the file declares its kind, because the `agents/` directory in the path lets the command infer it.

## As a proposal: the plan

```text
Resources will be created with
  credentials   API key (ANTHROPIC_API_KEY)
  host          api.anthropic.com
  organization  1b0c2a4d-6c1f-4f0e-9a57-2e8d1c3b4a5f
  workspace     wrkspc_01JwQvzr7rXLA5AGx3HKfFUJ

Preview  ./claude-lock.json (new)

± Name                    Plan
+ ./agents/summarizer.md  create

Resources  + 1 to create

Apply these changes? (y)es / (n)o / (d)etails
```

The upper block names the credentials and destination, the row names the action for this file, and the total counts the work. An interactive terminal pauses at the final line until you answer.

## As a record: the lockfile

After approval, `claude-lock.json` has three top-level keys: `"version": 1`, `origin` and `resources`. The `origin` repeats the destination as `base_url` (`https://api.anthropic.com`), `organization_id` and `workspace_id`. Under `resources`, the key `"./agents/summarizer.md"` holds `"kind": "agent"`, `"id": "agent_011CYm1BLqPXpQRk5khsSXrs"`, `"version": "1"`, `"hash": "d23251c8d99b3613a64f3f8d87f5fad4"` and `"stamp": "1"`. Starting a session with the Summarizer takes the `id` from this entry.